**On-call note: the plugin review queue is suddenly full**

A security job that reads `reach` and `content_scan` from the Plugins API in a Claude Enterprise organization can produce a flood of flags. Check these causes before starting reviews.

**Every scanned plugin in a response shows `scan_unavailable`.** Scan results might be unavailable for now. Skip the `content_scan` tests for those plugins in this run, and don't treat the reading as a change in their scans. The reading is worth a flag in two cases: one plugin shows it while others don't, or a plugin shows it across several consecutive runs.

**Someone enabled the `null` scan test.** This stricter test flags a plugin whose `content_scan` or `content_scan.assessment` is `null`, meaning no completed scan is reported. In an organization where content scanning is off, it can flag the entire inventory.

**Someone widened the `reach` test.** `reach` summarizes how far a version reaches on members' machines and beyond. Moving from "is `remote`" to "is anything other than `contained`" adds `privileged` plugins, unclassified ones whose `reach` is `null`, and any value added in the future. A larger queue is the expected result of that stricter setting.

**The same plugins return every night as `errored`.** A scan whose `content_scan.status` is `errored` carries no `assessment`. Look at its `reason`. A `null` `reason` persists while the compliance configuration that prevented the scan is in place, so the test on `errored` will match that plugin on every run during that time.